Each time a hiker asks for a weekend plan, a trail-guide app has a Claude agent write route files. The developer tags every file name with a run number and filters on it later to work out which files belong to which request.

Claude Managed Agents can do that filtering in the listing call. A session is one run of an agent, and in the C# SDK the `ScopeID` option on `client.Beta.Files.List` limits the results to a single session. The listing covers what the agent wrote to `/mnt/session/outputs/`.

```csharp
var files = await client.Beta.Files.List(new()
{
    ScopeID = session.ID,
    Betas = ["managed-agents-2026-04-01"],
});
```

The `Betas` line is required. `ScopeID` needs the beta value `managed-agents-2026-04-01`, so the developer passes both options in the same call.